A geriatrician planning a Phase 3 trial notices that the draft recruits only middle-aged men, though older patients and women are likely to take the drug if it reaches use. A co-investigator proposes dealing with that once enrollment is under way.

The NIH/FDA protocol template in the clinical-trial-protocol skill, part of Anthropic's anthropics/healthcare repository, places that decision at the start. It notes continuing challenges in achieving clinically relevant demographic inclusion in clinical trials and says to focus on clinically relevant potential participants at the earliest stages of protocol development. It calls it essential that the population's characteristics be considered during trial planning, so the trial can meet its objectives and provide evidence for the total population that may use the intervention. Its examples are elderly and pediatric populations, women, and minorities. The geriatrician revises the planned population before the protocol is finalized.